A newsroom's archive-search MCP servers reach Claude through a research preview MCP tunnel in Claude Enterprise, and the tunnel's page says "Use connect tokens for this tunnel." A developer finds one connect token in a shared screenshot. The team has ruled out exposure of a Beta token, Tunnels API key, cluster, host, or Owner's account, and wonders what remains.

For pages with that banner or a **Beta token**, a catch-all case covers anything else that could be exposed. First see whether a compromise case applies; if so, follow the compromised MCP tunnel response. Otherwise, follow the standard leaked token response, which covers one kind of exposed token.

If no compromise case fits the newsroom, an Owner finds the token under **Connect tokens** by its partial **Token** value and selects **Revoke** in its three-dot menu. The team then checks certificates and tokens and deploys new connect tokens.